**Only one team's upstream has access to a certain model. How should I expose it in the Claude apps gateway without causing failures for everyone else?**

List the model in the `models` section of `gateway.yaml` under a custom ID, meaning one that isn't a built-in Claude model ID, and map it to that team's upstream alone in its `upstream_model:` map. A custom ID skips upstreams that are missing from that map.

Watch the model's built-in ID as well. If the gateway offers it alongside your custom one, developers on other teams can start on it by default, and their requests can fail. Restricting the team's upstream with a `groups` list of identity provider groups requires Claude Code v2.1.314 or later on every replica.